**Q: I assumed `terraform destroy` would just remove my Claude Managed Agents agent like any other resource. Isn't that how it works?**

Not with the default settings. In the Anthropic Terraform provider, the `anthropic_beta_agent` resource has a `deletion_protection` argument that defaults to `true`, and while it is `true` Terraform refuses to destroy or replace the agent. Destroying or replacing the agent archives it.

The order of steps matters. Set `deletion_protection` to `false`, apply that change first, and only then destroy or replace the agent:

```terraform
resource "anthropic_beta_agent" "example_beta_agent" {
  model               = { id = "claude-opus-5-5" }
  name                = "My First Agent"
  deletion_protection = false
}
```

The same protection covers replacement, so a change that would replace the agent needs that prior apply too.